**Question:** Our backend is Go, and a partner team uses PHP. What are the storage and key fields called when creating an EFS workspace through the Admin API?

**Answer:** For an Enterprise Frontier Safeguards (EFS) workspace on Claude Platform, the names are:

| Field | Java | PHP | C#, Go |
| --- | --- | --- | --- |
| `safeguards_storage` | `safeguardsStorage` | `safeguardsStorage` | `SafeguardsStorage` |
| `transcripts_storage` | `transcriptsStorage` | `transcriptsStorage` | `TranscriptsStorage` |
| `external_key_id` | `externalKeyId` | `externalKeyID` | `ExternalKeyID` |

Point both storage fields at one and the same bucket. If they name different buckets, Transcripts (readable copies of prompts and responses) and Safety Cases might not arrive. Set the key field only if you use a customer-managed key, and watch the casing: Java ends in `Id`, while PHP ends in `ID`.